Suppose a team has replaced the certificate authority (CA) on its Claude Enterprise MCP tunnel and the old one no longer signs anything. That leftover CA still takes up a slot, because a tunnel can hold only 2 CA certificates and every unrevoked one counts, expired or not. Once both slots are full, claude.ai shows "Limit of 2 certificates reached", or setup fails. Revoking the unused CA removes it from the count. This action and rerunning setup are the two tasks grouped under the name Setup repairs.